**Version checked, digest checked, and Helm still refuses our Claude Enterprise MCP tunnel chart with `chart reference digest mismatch`. Any way to deploy while we wait to hear from Anthropic?**

Yes, for an urgent change. Delete the `:<chart-version>` part of the chart address and leave the digest in place. The digest must be the one that you verified yourself, never the one that the registry shows in the error message, since that value can belong to a replaced chart. This workaround assumes that both the version and the digest in your command match your records or the MCP tunnel releases list. It's a measure for the meantime, so still contact your Anthropic account team about the mismatch.